**I'm scripting a little report of each customer's EFS storage stack: bucket, region, key, roles, template version. Which fields should I read?**

Read the stack's outputs, which cover all of that. The CloudFormation template for an Enterprise Frontier Safeguards (EFS) customer-held Amazon S3 bucket reports the bucket as `BucketName`, the region of both bucket and key as `BucketRegion`, and the KMS key that encrypts the bucket as `KeyArn`. `TemplateVersion` gives the file's version and is `"2"` in this template. Each of the seven IAM roles has an ARN output: `IngestRoleArn`, `ReadRoleArn`, `MaintenanceRoleArn`, `MediaErasureRoleArn`, `VerifyRoleArn`, `TranscriptsRoleArn` and `ReviewRoleArn`. That makes eleven outputs in total.